**Q: Where does Claude get its answers when the Ableton Knowledge plugin is installed? And can I trust them?**

With Ableton Knowledge, a Claude marketplace plugin for questions about Ableton products, Claude looks through four kinds of material: product manuals, official release notes, knowledge base articles and transcripts of video tutorials. It uses what it finds there to give relevant answers.

Trust has limits, and the plugin's listing states them. The plugin is an experimental prototype, and its results "may be incomplete, outdated, or incorrect." The listing tells users to always verify important information against official documentation. If an answer about Live or Push matters for a decision, check it there before acting on it.